Earlier in the afternoon, Claude started a dev server for Hana's storefront project and sent helper agents off to work on parts of the job. Now she can't remember what is still running, and she wants the dev server stopped.

The Claude Code VS Code extension has a view for exactly this, called the agent map. Hana types the following in the prompt box at the bottom of the chat panel:

```text
/tasks
```

The agent map opens and lists the session's subagents (those helper agents) together with its background tasks, such as the dev server. Clicking a row opens a card for that subagent or task. On the card she can read its activity or stop it. She clicks the dev server's row, checks what it has been doing, and stops it from there.